**`sandbox.enableWeakerNetworkIsolation` in Claude Code**

`sandbox.enableWeakerNetworkIsolation` is a Boolean Claude Code setting that defaults to `false`. When `true`, sandboxed commands on macOS can reach `com.apple.trustd.agent`, the system TLS trust service. Go-based tools such as `gh`, `gcloud`, and `terraform` need that service to verify TLS certificates when you use `network.httpProxyPort` with a MITM (man-in-the-middle) proxy and a custom CA (certificate authority). The setting reduces security, because the trust service becomes a potential path for data exfiltration.

```json
{
  "sandbox": {
    "enabled": true,
    "enableWeakerNetworkIsolation": true
  }
}
```